Every night, a script written by data engineer Farid matches his Claude Enterprise company's add-ons against an inventory table by their short lowercase label. One morning a row shows as deleted and a new one appears, though a colleague merely relabeled her own add-on in claude.ai.

In the Claude Plugins API, the stable key for a Plugin is `id`. A member-owned Plugin, one living in a member's personal plugin marketplace, gets a new `name` when its owner renames it in claude.ai, while its `id` stays the same. An organization-owned Plugin behaves differently: its `name` is fixed for its lifetime, so the name supplied in the manifest to Create Plugin (`POST /v1/organizations/plugins`) deserves care. Farid should join his table on `id`. The Plugins API is offered to Claude Enterprise organizations only; Claude Console organizations and those with HIPAA readiness enabled are excluded.